During a code review, a security engineer asks whether a crafted address could make the local health record connector send requests to an internal network host. This attack is server-side request forgery (SSRF), and mcp-server-fhir, the experimental FHIR connector in the anthropics/healthcare repository, guards against it only in part. Its guard is hostname-pattern based, not socket-level.

Literal private IPs, literal link-local IPs and known metadata hostnames are rejected. A hostname that DNS-resolves to a private IP is not rejected, which the README labels a TOCTOU (time-of-check to time-of-use) issue.

According to the README, the gap is mitigated by the user's-own-machine threat model, as the server runs as a subprocess on the user's machine. The README describes full socket-level filtering as a follow-up, so the engineer should record it as not yet in place.